Twelve fields describe each session returned by the Claude Enterprise Compliance API's remote session list, `GET /v1/compliance/apps/sessions/remote`. Identity comes from `id` (for example `cse_01WpQrStUvXyZaBcDeFgHjK6`) and `organization_uuid`. The people and agents involved appear in `user`, `agent_id` and `started_by_user`. State and timing are in `status`, `created_at` and `updated_at`. The remaining context is `product_surface`, `claude_project_id`, `scheduled_task_id` and `tags`. The response places these session objects in its `data` array, alongside `next_page`.